Both Claude Console organizations and Claude Enterprise organizations can call the Usage and Cost Analytics API, which reports how many tokens the organization used and what that usage cost. It answers spending questions. Product analytics, such as Claude Code productivity metrics or engagement and adoption figures, come from two other APIs: the Claude Code Analytics API and the Claude Enterprise Analytics API. For a Claude Enterprise organization, the Analytics API key created in claude.ai with the `read:analytics` scope also works with the Usage and Cost Analytics API.